# Decision guide: who controls auto-open in Claude for M365

Three controls affect whether the Claude task pane opens with an Excel, PowerPoint, or Word document. All of them concern one value saved in the file, `Office.AutoShowTaskpaneWithDocument`, which asks Office to show the pane when the document opens.

| Goal | Control | Who sets it |
| - | - | - |
| Change one document | **In this file** | A user with the file open for writing |
| Change what happens in files with no value yet | **In files where you've opened Claude** | Each user |
| Make that user switch start off | `auto_open.default_on` feature control | An administrator |

**Choose In this file** when a particular document should or should not open the pane. The switch, under **Auto-open Claude**, shows the file's value after the user has signed in or connected and the chat has opened. Off writes `false`, Microsoft's documented means of disabling automatic opening, and that lasts until someone switches it on and writes `true`. The file must be saved for either change to apply.

**Choose In files where you've opened Claude** to decide how untouched files are treated the first time the chat opens in them. With it on, the add-in stores `true`. With it off, the value is left unset and **In this file** starts off, although the add-in still writes `claude.fileId`, the random identifier that lets it recognize the file. Files that already hold a value are unaffected.

**Choose the feature control** to change the starting position, which is otherwise on. It sets a default and does not lock anything: users can still turn the switch on, and a choice a user has already made outlasts later changes to the default. The switch also starts off when the add-in cannot confirm the administrator's settings for the active connection, such as one the user chose to keep although the deployment named another.